**I thought touching anything tool-related wiped the whole prompt cache. Does a different `tool_choice` value really throw away my cached tool definitions and system prompt?**

No, those two parts survive. With prompt caching on the Claude Messages API, a change to `tool_choice` between requests invalidates the cached messages only. Tool definitions and the system prompt stay cached.

Take a conversation that runs with `tool_choice` at `auto`, followed by one request that switches it to `none` so that Claude can't call tools. On that request:

- the cached tool definitions remain valid,
- the cached system prompt remains valid,
- the cached messages are invalidated.

Keeping the same value across requests avoids this particular invalidation. The parameter goes by `toolChoice` in the Java and PHP SDKs and `ToolChoice` in the C# and Go SDKs.